The list endpoint for local sessions in the Compliance API, `GET /v1/compliance/apps/sessions/local`, covers every linked organization that the Claude Enterprise Compliance Access Key can read. Its response holds session metadata and no transcript content. Organization and user filters, which the remote session list offers, do not exist here, so time bounds such as `created_at.gte` and `created_at.lt` are the way to narrow the results.